The Shopify payout read in the month-end-prep skill of Anthropic's Small Business plugin can fail when the connector's scopes exclude Shopify Payments. In that case the reconciliation of orders to revenue still runs. The reconciliation of payouts to the bank has two possible outcomes: it uses the payout report the owner exports from Shopify, or it is listed as not reconciled this month. The skill tells Claude to say which one happened.